**Restricting both web tools takes two lists**

To keep a host away from an agent's searches and from its page fetches, a developer using per-tool lists has to set one on each tool. In Claude Managed Agents (beta header `managed-agents-2026-04-01`), each web tool owns its list, and neither inherits from the other. That independence also permits mixed setups, such as an allowlist (`allowed_domains`) on one tool next to a blocklist (`blocked_domains`) on the other. The lists live on the separate `web_search` and `web_fetch` entries of the agent toolset.